**Our self-hosted sandbox sits behind a strict firewall. That covers web search and web fetch for the agent, right?**

No. In Claude Managed Agents (beta), the web tools run on Anthropic's servers, so a self-hosted sandbox and its firewall do not limit them. An `unrestricted` environment doesn't either. Set `allowed_domains`, the per-tool allowlist, on both `web_fetch` and `web_search` for every type of environment.

Treat the `web_fetch` list as a security control and name only the sites the agent needs, because any URL the agent fetches can carry data to the site it points to. On `web_search`, list the sites you want results from.